**Q: Cookbook Pinecone RAG, Python. Exact search call? What goes in as the vector?**

The Claude Cookbook recipe "Retrieval-augmented generation using Pinecone" (February 18, 2024) embeds the question with Voyage AI's voyage-2 model and then searches with `index.query`:

```python
question_embed = vo.embed([USER_QUESTION], model="voyage-2", input_type="query")
results = index.query(vector=question_embed.embeddings, top_k=5, include_metadata=True)
```

The `vector` argument receives the `.embeddings` attribute of the object that Voyage's `embed` method returned, rather than that object itself. With `top_k=5`, five matches come back. In this code `vo` is the client from `voyageai.Client(api_key=VOYAGE_API_KEY)`, and `index` comes from `pc.Index(index_name)`, where `pc` is the Pinecone client and the index is named `amazon-products`.